Four `catch` branches guard the model router of a warehouse robot maintenance assistant: one for moving to a newer Claude model, one for moving to an older one, one for going there and back, and one for stepping down while also shortening the history. None has ever fired.

That matches the Claude API's behavior with replayed `thinking` blocks, the earlier reasoning returned in later requests. As of 2026-09-03, an upgrade, a downgrade, a round trip, and a downgrade combined with an edit all return 200. The setting `prefix_mismatch_behavior` makes no difference here: `"error"` mode and `"drop_block"` mode give the same result.

What changes is whether the reasoning gets used. On a downgrade from Claude Fable 5.1 to Claude Opus 5, the Fable 5.1 blocks are left out of that call and stay in `messages`. The behavior is dated, so the Preserved thinking page is the place to confirm it.